Hobbyists paste links to parish records and cemetery indexes into a genealogy assistant. One archive opens normally in the developer's browser, yet Claude's web fetch tool returns this for it:

```json
{
  "type": "web_fetch_tool_result_error",
  "error_code": "url_not_allowed"
}
```

The code means that a rule blocked the URL. An HTTP failure would be reported as `url_not_accessible` instead. Two families of rules can be responsible. The first is domain filtering, which covers `allowed_domains` and `blocked_domains` as well as the organization's settings. The second is restrictions on Anthropic's side, such as private addresses, `robots.txt`, and URLs that appear to contain a credential the developer did not provide.

A sensible order is to review the domain filters and organization settings first. Next, check whether the link points to a private address, whether the site's `robots.txt` blocks it, or whether it carries something resembling an API key or password.